A travel booking company in Lisbon plans its costs in euros. Its developer is adding a settings screen for the spending ceiling on each itinerary-research agent run, and he has sketched a dropdown for choosing the currency.

The dropdown can go. In Claude Managed Agents (beta `managed-agents-2026-04-01`), that ceiling is a session budget, a hard spend cap on one session, and USD is the only `currency` it supports. The budget is also measured at list prices, as the field name `max_list_cost` indicates. His screen should therefore produce a US dollar figure at list price and send it as cents in an integer string. For a $40.00 cap, the raw HTTP body of `POST /v1/sessions` contains:

```json
"budget": {
  "type": "limit",
  "max_list_cost": { "amount": "4000", "currency": "USD" }
}
```